**Q: Our codebase has somehow ended up with several HTTP clients. Does that matter for security, and is there a quick way to sort it out?**

It matters. Anthropic's "Zero Trust for AI Agents" guide observes that most large codebases accumulate multiple libraries doing the same job, such as several HTTP clients or several JSON parsers. Each one adds attack surface for no functional gain.

The guide suggests a one-hour dependency-tree audit. You point a frontier model at your lockfile and ask it which dependencies overlap and what migration would look like. According to the guide, this often surfaces consolidation worth doing.